**The owner-liveness-sweep action: scope and design**

The anthropics/claude-plugins-community GitHub repository holds a plugin marketplace, and some marketplace entries are external ones that point to repositories on github.com. The `owner-liveness-sweep` action checks all of those external github.com entries as one corpus. It asks whether each entry's source is still available and verifies each entry's owner.

The action only reports. Its findings are written to the step summary and to a findings JSON. It never edits the marketplace, and it never removes an entry.

Findings fall into six classes at three levels of severity. One class, `identity_changed`, fails the run. Three are reported: `owner_missing`, `repo_moved` and `repo_missing`. The last two, `unbaselined` and `baseline_orphans`, are informational and concern the baseline, the committed record of owners and their GitHub account ids.

A related check runs inside a different action. `bump-plugin-shas`, the maintenance loop that discovers stale external SHAs and opens a PR, verifies each entry it is about to bump. That per-bump check is the sweep's companion, but it looks only at entries being bumped. The sweep covers the whole corpus, including every entry that is not being bumped, so it catches drift that a per-bump gate never sees.

Testing is handled by `test-sweep.sh`, a hermetic suite that makes no network calls. It uses a PATH-shimmed `gh` and fixture GraphQL responses, and it is wired into validate-plugins.yml alongside the bump action's suites.